# Migration note: moving a gatewayed `ant` script to a named profile

A script that calls the Claude API with the `ant` CLI through a gateway can behave differently once `--profile` is added. A profile is a named configuration selected for a single command.

## Before: no profile

Gateways and proxies often require headers of their own, and `ANTHROPIC_CUSTOM_HEADERS` is how `ant` (latest version) adds them. Suppose the gateway wants the API key in `X-Api-Key`, whereas `ant` places it in `Authorization`. The script supplies the key as a custom header line and clears both credential variables, so that `Authorization` isn't sent alongside it:

```bash
unset ANTHROPIC_API_KEY ANTHROPIC_AUTH_TOKEN
ANTHROPIC_CUSTOM_HEADERS="X-Api-Key: <key>" \
  ant --base-url https://gateway.example.com models list
```

## After: with `--profile`

Unless a key or token is piped to the command, a `--profile` request ignores three things:

- the `ANTHROPIC_BASE_URL` environment variable,
- an `Authorization` line in `ANTHROPIC_CUSTOM_HEADERS`,
- an `X-Api-Key` line in `ANTHROPIC_CUSTOM_HEADERS`.

The `X-Api-Key` arrangement above therefore stops taking effect when a profile is selected and nothing is piped in. The gateway address must come from `--base-url` or from the profile's `base_url` setting:

```bash
ant --profile staging --base-url https://gateway.example.com models list
```

## Verifying the change

Run the old and new commands with `--debug` and compare them. The flag prints the full HTTP request and response to stderr, with API keys redacted, so the output shows which headers left the machine.

## Where the migration doesn't apply

On Claude Models on Google Cloud (Anthropic managed), `ant` ignores `ANTHROPIC_CUSTOM_HEADERS` altogether. Custom headers can't be sent there, including any that a gateway requires.